**Controlling which dispositions a Zoom Contact Center queue has**

Dispositions can be attached to a queue individually or as sets. In the Zoom Contact Center API, POST `/contact_center/queues/{queueId}/dispositions` assigns dispositions (`assignQueueDispositions`) and GET on it lists them (`getQueueDispositions`). For sets, POST and GET go to `/contact_center/queues/{queueId}/dispositions/sets` (`assignQueueDispositionSets`, `getQueueDispositionSets`). Detaching a disposition is DELETE on `/contact_center/queues/{queueId}/dispositions/{dispositionId}`, called `deleteQueueDisposition`. Detaching a set is DELETE on `/contact_center/queues/{queueId}/dispositions/sets/{dispositionSetId}`, called `deleteQueueDispositionSet`.